**Removing one departing developer**

A contractor's engagement at a design software firm ends on Friday. Elena, the IT administrator, must cut that one person's access to Claude Code through the Claude apps gateway while everyone else keeps working. She wonders whether she has to change the gateway's signing secret.

Offboarding a single developer happens in the identity provider (IdP), the login service that the gateway relies on. Elena disables the contractor there and revokes their refresh token. If the IdP refuses their next refresh, their session ends within the `ttl_hours` lifetime, the length of a gateway session.

The cutoff may not be immediate, since the current session can last until that lifetime runs out, so Elena checks `ttl_hours` when timing the change. Replacing the whole `session.jwt_secret` value belongs to a different procedure, the one that makes every user sign in again.